Hint cards for an escape room chain are drafted by Claude in bulk, and the developer wants the admin page to show "ready" once the run is over. Seeing a constant named `ENDED`, she assumes an enum and starts writing the comparison the way she would for any Java enum.

That assumption is wrong for the Message Batches API in the Java SDK. What `processingStatus()` returns on a `MessageBatch`, the object representing a submitted batch, is an instance of a class and not a Java enum value. The comparison is therefore made with `equals`:

```java
if (batch.processingStatus().equals(MessageBatch.ProcessingStatus.ENDED)) {
    System.out.println("ready");
}
```

The same call, negated with `!`, serves as the condition of a loop that keeps waiting while the batch has not yet ended.